**Detecting that one thread is done, as opposed to the session**

A reader of Claude Managed Agents (beta) events needs a signal that the turn has ended, and the signal to watch depends on the stream being read. On a thread stream (`/threads/{thread_id}/stream`), completion of that thread's turn and its move to idle are announced by `session.thread_status_idle`, so the read loop exits there. A preview loop attached to the session-level stream (`/events/stream`) ends on `session.status_idle`. Choose the event type that matches the endpoint when writing the exit branch.